**We're upgrading the Zoom Meeting SDK in our macOS app. What do we test first?**

Start with the custom UI features: annotation, share and immersive. That ordering comes from the macOS Meeting SDK versioning and compatibility reference in the Zoom plugin for Claude, a partner-built plugin in Anthropic's knowledge-work-plugins GitHub repository that helps with planning, building and debugging Zoom integrations. Its wording is "Verify custom UI features (annotation/share/immersive) first during upgrade testing." The advice concerns the order of checks and does not limit their scope, since the same reference also recommends re-testing controller/delegate contracts on upgrade. In practice, put those three custom UI features at the top of the upgrade test plan.